**What can follow `!scheduled`**

Claude Tag's `!scheduled` command, which lists the routines (standing work such as scheduled jobs) in a Slack channel, accepts a channel mention or ID after it, as in `@Claude !scheduled #other-channel`. Other text is handled according to its length. One word that is neither a channel mention nor an ID gets a reply explaining how to use the command. With two or more added words, the message counts as an ordinary prompt and starts a normal turn.